Finding the loudest current speaker in a Zoom Video SDK for Web session needs no extra sorting, because the SDK orders its list of active speakers by volume and puts the loudest at the front. Every entry gives the speaker's `userId` and `displayName`. That list is the payload of the `active-speaker` event, which fires when active speakers change.

```typescript
client.on('active-speaker', (payload: {
  userId: number;
  displayName: string;
}[]) => {});
```